At a weekend hackathon, a team building a lost-pet poster generator creates an empty Google Cloud project and writes code around `AnthropicVertex`. Nobody has touched the project's settings yet.

That Anthropic SDK client targets Claude Models on Google Cloud (Google managed), in which Google operates Claude models as part of its Agent Platform. The project needs two things:

1. The Agent Platform API enabled. Its service name is `aiplatform.googleapis.com`.
2. Agent Platform IAM roles granted to whoever will make the calls.

The team manages this offering in the Google Cloud console, where it appears as Claude models in Model Garden (https://cloud.google.com/model-garden).

One teammate suggests granting `roles/claude.user` and opening the Claude Console at `platform.claude.com`. That role and that console serve Claude Models on Google Cloud (Anthropic managed), a different offering with separate access.